**`plugin.json` in a design system plugin**

`.claude-plugin/plugin.json` identifies one plugin that carries a design system, the brand files Claude uses for designs and slides in Claude Desktop on third-party (3P).

```json
{
  "name": "acme-design-system",
  "displayName": "Acme Design System",
  "version": "1.0.0",
  "description": "The Acme brand."
}
```

`name` must be the same as the plugin's name in the marketplace's `marketplace.json`. `displayName` is the title shown to users, and without it they see the plugin's name. `version` should go up whenever the files change.